A team member at a software company can edit a shared project but finds no way to add the cost code that finance asked for. The company's developer tried the API instead and got nowhere either. The project runs on the new version of projects, which is in beta.

Project tags, also in beta on Claude Enterprise plans, work differently there. Normally anyone with "Can edit" access can tag a project, but in the new version of projects only the project's creator can. The Admin API can't tag these projects yet, and organizations that require trusted devices can't tag them yet at all. If the company doesn't require trusted devices, the fix is to ask the person who created the project to add the tag and its value.